A translation agency is moving its Claude-based glossary tool off the Claude API and has not yet picked between Microsoft, Google and Amazon. The engineer relies on the SDK re-sending declined requests to a second model and wonders whether that narrows the choice.

That behavior is client-side fallback: middleware in the Claude SDK that retries a refused request on the next model in a list. It is offered on all three clouds, and its status is beta everywhere. The platforms are:

- Claude API
- Amazon Bedrock
- Amazon Bedrock (bedrock-runtime)
- Claude Platform on AWS
- Claude Models on Google Cloud (Anthropic managed)
- Claude Models on Google Cloud (Google managed)
- Microsoft Foundry

On each platform the feature applies only to the Messages API, and the middleware handles calls to the SDK's beta Messages methods.